**A colleague remembers that only the Fable family needs the special retention mode for non-EFS customers on Bedrock. Is that the complete list?**

Claude Opus 5.6 belongs on it too. On Amazon Bedrock, a platform must set its AWS account's retention mode to `aws_review` before serving Claude Fable models or Claude Opus 5.6 to end customers who don't use Enterprise Frontier Safeguards (EFS). EFS is the program that keeps retained prompts and responses in storage the customer controls. Without it, Amazon stores and reviews any requests that are retained.

The mode must be set in each Region the platform uses:

```bash
aws bedrock put-account-data-retention --mode aws_review --region us-east-1
```